A math department chair reviewing short checks his team got from Claude wants a few things he can confirm at a glance. Three lines in the cross-cutting checklist of Anthropic's `k12-check-for-understanding` skill give him that.

First, the focus must have been confirmed with the teacher before anything was built, and every item must be scoped to it; a standard holds several separable ideas, and the skill says scoping to one gives more actionable signal. Second, the check has 1–3 items, no more, since a check for understanding is meant as a five-minute read of a class. Third, the coherence map, analyzed while the items are built, must ground every prior-grade versus on-grade route, meaning each call about whether a response points to earlier-grade content or to the current grade's work.